A museum archivist who codes on the side has 900 catalogue passages to make searchable. His first script handled a few dozen in one request, and he now wants a tidy way to process the whole collection.

The Claude Cookbook RAG (retrieval augmented generation) guide, published July 2, 2024, solves this in its Python class `SummaryIndexedVectorDB`. It sends texts to Voyage AI's `voyage-2` embedding model in batches of 128, looping so that more than 128 documents can be embedded. Here `self.client` is a `voyageai.Client`, which needs a Voyage AI API key.

```python
batch_size = 128
result = [
    self.client.embed(texts[i : i + batch_size], model="voyage-2").embeddings
    for i in range(0, len(texts), batch_size)
]
self.embeddings = [embedding for batch in result for embedding in batch]
```

The loop yields one list per batch, so the last line flattens them into a single list of embeddings.